# Troubleshooting: The Document Is Too Large for the Contextual Retrieval Prompt

**Applies to:** contextual retrieval in Python, as taught in Claude Academy's "Claude with Amazon Bedrock" course.

**Problem.** You are adding context to the chunks of a retrieval-augmented generation (RAG) pipeline, and the source document does not fit in a single prompt.

**Cause.** In its basic form, contextual retrieval sends Claude two things for every chunk: the chunk and the original source document. Claude returns a short snippet that situates the chunk within that document. Because the whole document travels in each prompt, a very long one does not fit.

**Fix.** Pass a reduced set of context in place of the entire document. A selection of chunks is enough for Claude to produce meaningful context, and it keeps the prompt from being overwhelmed. In the loop below, `add_context(text_chunk, source_text)` is the function that prompts Claude and returns the snippet followed by the chunk, and `retriever` is the example's retriever database.

```python
for i, chunk in enumerate(chunks):
    context_parts = []
    context_parts.extend(chunks[:min(num_start_chunks, len(chunks))])

    start_idx = max(0, i - num_prev_chunks)
    context_parts.extend(chunks[start_idx:i])

    context = "\n".join(context_parts)

    contextualized_chunk = add_context(chunk, context)
    retriever.add_document({"content": contextualized_chunk})
```

**Reading the loop.**

- `num_start_chunks` sets how many chunks come from the opening of the document, capped at `len(chunks)`.
- `num_prev_chunks` sets how many chunks directly before position `i` are included, with `max(0, ...)` keeping the start index at zero or above.
- `"\n".join(context_parts)` merges both groups into one string, which takes the place of the full document as the second argument to `add_context`.
- `retriever.add_document` receives the contextualized chunk under the `"content"` key.